One session, one fresh sandbox: a developer who self-hosts Claude Managed Agents, currently in beta, can arrange things so that every session starts in a new sandbox. Doing so makes it possible to set the filesystem, the resource limits, and the network controls individually for each session. This arrangement is called the sandbox-per-session pattern. Three setups produce it, namely a Helm chart for Kubernetes clusters, a spawn script, and an SDK poller.